**Our Claude Tag federated connection still fails after I tried every troubleshooting fix. Who do I go to now?**

Contact your Anthropic account team. That is the next step when none of the troubleshooting entries for Claude Tag's federated agent access resolves the problem, whichever kind of connection is failing: a gateway, an AWS role, a Google Cloud identity, or an authorization server.

Send details that identify the failing request: your organization name, the channel, the time with its time zone, the error text Claude reported (with the HTTP status and connection name where shown), and the matching record from your own logs. Leave tokens out of the message entirely. Anthropic's logs already record why a token was refused or not issued, so the team has no need for one.